A tutoring marketplace's developer drafts a support ticket: the stored log has a `cleared` event later than the sign-off that the Compliance API's Security posture response still shows. One lookup should come before sending it.

When the newest stored `attested`, `changed`, `renewed`, or `cleared` activity is newer than the `attested_at` of a present `attestation`, search for another activity from almost the same time. If one exists, the verdict is Expected, because changes made at almost the same time can be stored in either order.

Without such a second activity, the verdict is Look into. Contact Anthropic support once, after the next run that reads the organization shows the mismatch again.

A combination that fits no other decision-table row is also a Look into, flagged for review once.